On her first day with a new laptop, a paralegal asks Claude to research a landlord-tenant question, and Claude tells her that a required connection is missing and goes no further. This is what the `cocounsel-legal:deep-research` skill of the CoCounsel Legal plugin instructs. Its one prerequisite is that the `cocounsel-legal` MCP server, through which Claude calls Westlaw Deep Research, must be connected.

The skill gives Claude an order to follow. Before starting any research, it verifies that the server is available. If the server is not connected, it informs the user and stops. For the paralegal, the fix is to get the `cocounsel-legal` MCP server connected and then ask her question again, since the skill's research cycle cannot begin without it.